**`first_page.last_id` and `first_page.data` explained (Anthropic Python SDK)**

`last_id` holds the cursor for the next page of a Claude API list result, and `data` holds the items on the current page. Both are read from the page object that a list method returns in the Anthropic Python SDK, which allows direct work with the returned data. The example is async; remove `await` for non-async usage.

```python
first_page = await client.messages.batches.list(limit=20)

print(f"next page cursor: {first_page.last_id}")
for batch in first_page.data:
    print(batch.id)
```